**`run_task()` in the latency notebook**

`run_task()` is a function in the Claude Cookbooks latency notebook, whose eval is the `desk_agent` auto-claims package. It follows the same rules as the loop that the cookbook's authors ran, with one exception in those rules: it ends a task at `TIME_LIMIT`, which the authors' loop didn't have. The `desk_agent` package itself includes no script that runs a full sweep.